**I'm writing a parser for Zoom's `recording.completed` WebSocket message. What's inside the payload object?**

Going by the WebSockets event reference in the Zoom plugin, a partner-built Claude plugin in Anthropic's knowledge-work-plugins repository, `payload.object` carries the meeting details `id`, `uuid`, `host_id`, `topic`, `start_time` and `duration`, then `total_size`, `recording_count` and a `recording_files` array. Each array entry describes one file and can include `id`, `meeting_id`, `recording_start`, `recording_end`, `file_type`, `file_size`, `download_url` and `status`. The example has an `MP4` entry with all eight fields and a `TRANSCRIPT` entry with only four:

```json
{
  "id": "file124",
  "file_type": "TRANSCRIPT",
  "file_size": 52428800,
  "download_url": "https://zoom.us/rec/download/..."
}
```

Since the two sample entries differ, your parser shouldn't assume every field is present on every file.